**`server: "websearch"` in Claude Desktop on 3P**

In Claude Desktop on 3P, `managedMcpServers` is the managed-configuration key that lists MCP servers. An entry whose `server` field is `websearch` turns on the bundled web search connector. The `server` field is set instead of a transport, and the in-app configuration window labels this entry type **Web search**. The connector runs searches from the user's device and is meant for inference providers that lack built-in search. Deployments on the Anthropic API or Vertex do not need it, because the model's built-in web search is available there.

```json
{ "name": "web-search", "server": "websearch", "provider": "brave" }
```